**`Cache-Control: private` and `Vary: x-api-key` on the Access Transparency log endpoints**

`Cache-Control` always includes the `private` directive on responses from the Compliance API's transparency log endpoints, served under `https://api.anthropic.com/v1/compliance/transparency_log/`. The responses also carry `Vary: x-api-key`. These headers mark each response as cacheable only by the client that requested it, so a shared cache must not sit in front of these endpoints. The transparency log, which is in beta, is an append-only, signed record of an organization's Access Transparency events, and Access Transparency is available to eligible customers.